**Q: I've written Snapchat ad scripts for years and don't need first drafts. Can the creative skill in the Snapchat Ads – Automations.app plugin critique what I already have?**

It can. The Claude marketplace listing for Snapchat Ads – Automations.app says the snapchat-ads-creative-direction skill either drafts or reviews, so existing work is within its scope. What it handles is Snapchat Ads creative, hooks, scripts and format choices, with mobile-first ads as the target. You can hand it a finished script or hook for review, or ask for a draft on a day when you do want a starting point, including a view on which format to choose.